A grant writer, Rafael, has a ZIP ready containing his proposal format for Claude. Along the way he renamed a template and rewrote half the instructions, and he wants a short checklist before he sends it up.

His package is a custom skill: a folder with a `SKILL.md` file, which opens with YAML frontmatter (`name` and `description`) followed by instructions. Four checks come before uploading the ZIP:

1. Review `SKILL.md` for clarity.
2. Verify that the description accurately reflects when Claude should use the skill, since Claude reads it to decide when to load the skill.
3. Check that every file the skill refers to exists.
4. Validate the frontmatter against the Agent Skills specification, the standard skills follow, with `skills-ref validate ./my-skill` once that tool is installed.

The third check is where Rafael finds that a step still points to the template's old filename.